**The self-signed cert on our Claude Managed Agents dispatcher is getting old. How is it renewed, and do sandboxes that are already running pick up the new one?**

The certificate for the Kubernetes install is made with `-days 825`, so renew it before day 825. Run the same commands that created it: the `openssl req` command, then the two `kubectl` commands that write the TLS Secret `cma-dispatcher-tls` and the ConfigMap `cma-dispatcher-ca`, for example:

```sh
kubectl -n cma create secret tls cma-dispatcher-tls --cert=tls.crt --key=tls.key \
  --dry-run=client -o yaml | kubectl apply -f -
kubectl -n cma create configmap cma-dispatcher-ca --from-file=ca.crt=tls.crt \
  --dry-run=client -o yaml | kubectl apply -f -
```

Restart the dispatcher afterwards. Running sandboxes do not switch over. The certificate is its own CA, and they keep the old CA until they are replaced.